**Does the Viewer role see what's inside a memory store?**

*I assumed Claude Viewer only shows store names and IDs. My teammate says it exposes the actual memories too. We use Claude Models on Google Cloud (Anthropic managed). Who's right?*

Your teammate is. `roles/claude.viewer` includes `memoryStores.get`, and that one permission reaches the store itself, the memories it holds and its version history. It authorizes these routes:

```
GET /v1/memory_stores/{memory_store_id}
GET /v1/memory_stores/{memory_store_id}/memories
GET /v1/memory_stores/{memory_store_id}/memories/{memory_id}
GET /v1/memory_stores/{memory_store_id}/memory_versions
GET /v1/memory_stores/{memory_store_id}/memory_versions/{memory_version_id}
```

The other two predefined roles, `roles/claude.user` and `roles/claude.admin`, include `memoryStores.get` as well. Anyone granted any of the three can therefore read a store's memories and memory versions.